Does a reply look different when Claude is called through Microsoft Foundry? Its format does not. A developer who wants usage information from a Foundry call finds it in the same `usage` object that the Claude API provides, because Foundry responses follow the standard Claude API response format. For response headers particular to Foundry, look to the correlation request IDs, `request-id` and `apim-request-id`.